**Can I move a saved Claude Fable 5.2 conversation to a different account and keep its reasoning?**

*We store full transcripts, thinking blocks included. Will replaying them from another account work, or will it throw?*

It won't throw, but the reasoning may not come along. Thinking blocks, which hold the model's earlier reasoning, are tied to an account when Claude Fable 5.2 or Claude Mythos 5.2 produces them. They're usable in that originating account and in any account linked to it. If some other account submits one, the API removes the block before it reaches the model and then completes the request successfully. So a replay from an unlinked account gets a normal response, generated without those earlier thinking blocks.